**Old sessions and new sessions: which changes reach which**

Several rules for dynamic workflows in Claude Managed Agents (beta) hinge on the moment a session is created. Dynamic workflows let the session's agent start workflow runs, which divide a large job among agents.

The workflow setting is copied at creation. An operator who disables workflows with an `agents.update()` sending `workflows: {"type": "disabled"}` affects later sessions only, and the agent stays that way until another update turns workflows on. A session opened an hour earlier holds the setting that it copied.

The refusal tied to tool names also happens at creation. If a custom tool named `ant__...` belongs to the session's agent once overrides are applied, to an agent in its roster of delegates, or to an agent in `workflows.predefined_agents`, the new session is refused with a 400. Sessions that were already created carry on. The repair is made on the agent: one that has such a tool accepts only an update whose `tools` contain no `ant__` name, so an update that turns workflows on must rename or remove the tool as well.

Creation is also the only time to set a session budget, which caps the session's spend with its runs counted in. A session that began without one can't be given one later. The unit is cents: a `max_list_cost.amount` of `"25000"` means $250.00 and not $25,000, and `"500"` means $5.

A budget that exists can still be changed while the session is alive. When spend reaches it, the session's runs pause. Raising the amount resumes the runs that the budget paused, and removing the budget does the same.